Most requests in the marketing intake channel now get answered quickly, yet Yuki, who leads the team, keeps finding a few that sat untouched. They have one thing in common: the colleague posted a question without mentioning Claude.

Her channel uses Claude Tag with a standing role, an instruction saved to channel memory so that it applies to everyone's threads. It reads:

```text
@Claude remember for this channel: when someone tags you on a request, answer it from the brand guidelines and the marketing process docs, name the doc you used, and route anything the docs don't cover to the right owner with a one-line summary.
```

As worded, the role covers requests where someone tags Claude in Slack. For the rest, Yuki can use Claude Tag's Triage requests recipe, which adds a weekly rollup that also sweeps posts that never tagged Claude.